**Passing beta headers to a Go model listing on API version 2026-10-21**

Go programs that list Claude models with a beta header have two things to change when they adopt the SDK for API version `2026-10-21`: the service they call and the params struct they fill in.

```go
page, err := client.Beta.Models.List(ctx, anthropic.BetaModelListParams{
	Betas: []anthropic.AnthropicBeta{beta},
})
```

The reason is that `Betas` is no longer a field of the non-beta structs `ModelListParams` and `ModelGetParams`. The listing struct that has it is `anthropic.BetaModelListParams`.